The cash-flow-snapshot skill from Anthropic's Small Business plugin has a default for customers with little history. If fewer than 3 payments exist for a customer, it takes the population mean as the point estimate and applies a ±30% variance band. On CSV data with at least 3 payments per income source, the skill computes the band from the actual payment variance and does not assume ±30%.